**The minimum content of an MCP progress update**

A token and a number are all that a progress update needs in version 2026-07-28 of the Model Context Protocol (MCP). The token is `progressToken` (typed `ProgressToken`) and the number is `progress`. A sender can extend the update with a numeric `total`, a `message` string, or `_meta` (typed `NotificationMetaObject`), none of which is mandatory. These five fields form the params of `notifications/progress`, defined as `ProgressNotificationParams`. The smallest valid params look like this:

```json
{
  "progressToken": "oivaizmir",
  "progress": 50
}
```